Rewriting an earlier message is off limits while Claude is still producing a summary of the conversation in a parallel request. A Claude API application may keep chatting during that period, but the only permitted change to its message list is adding new user and assistant turns at the end. Nothing already present may be edited. The restriction covers the time a background compaction request is running; background compaction (async compaction) is in beta on Claude Platform for select models.